Anthropic's "A guide to the anatomy of effective commerce agents" (September 2, 2026) observes that in a commerce enterprise many engineering teams build the agent, and that, unlike a service, an agent has no strict module boundary protecting one team from another. A change made by the pricing team shares a context window with checkout. The guide calls splitting the system into many subagents, one per business unit, the tempting fix, recommends against it for quality reasons, and outlines a process for de-risking multi-team collaboration instead.